**Q: New to the Python Agent SDK. `ClaudeSDKClient()` with no arguments runs fine, but where do I put settings like allowed tools or the permission mode?**

Settings go in a `ClaudeAgentOptions` object, which you import from `claude_agent_sdk` and pass to the client's constructor through the `options` argument. This example lists the Bash tool in `allowed_tools` and sets `permission_mode` to `"acceptEdits"`:

```python
import asyncio
from claude_agent_sdk import ClaudeSDKClient, ClaudeAgentOptions


async def main():
    options = ClaudeAgentOptions(allowed_tools=["Bash"], permission_mode="acceptEdits")

    async with ClaudeSDKClient(options=options) as client:
        await client.query("Count from 1 to 100 slowly, using the bash sleep command")
        async for message in client.receive_response():
            print(message)


asyncio.run(main())
```

The `options` argument is optional and defaults to `None`, which is why the bare constructor works. To change the permission mode for the current session later, call `await client.set_permission_mode(mode)`.